Going idle stops a session's sandbox but does not, by that stop alone, cost the agent its files. With self-hosted Claude Managed Agents on Docker Compose or Kubernetes, a script written in one turn is still there for the next sandbox of the same session. The files persist because every session is given a separate volume for its working directory, `/workspace`.